Ten minutes before a client pitch, a sales manager wants a short yes-or-no checklist for whether a slide deck looks like it came from the company. A sample of such a list is the quick reference card in `REFERENCE.md`, part of the applying-brand-guidelines custom skill in Anthropic's claude-cookbooks repository and written for the fictional Acme Corporation. Five items are must-haves: the company logo on the first page or slide, correct brand colors with no variations, approved fonts only, consistent formatting throughout and a professional tone of voice. Five more fall under "Never Use": competitor logos or references, unapproved colors or gradients, decorative or script fonts, pixelated or stretched logos, and informal language or slang. Checked against this card, a deck with a competitor's logo on a comparison slide or a script font in a title would fail.